**Removing a seat from a user who was provisioned automatically (Claude Enterprise)**

An automatic seat assignment on a Claude Enterprise plan can be revised afterward. Say a user was added through JIT or SCIM provisioning and received an Enterprise seat that they don't currently need. Anyone with the Admin role or higher can step in and change that member's status manually, including taking the seat away. The place to make the change is Organization settings > Members.